An auction-cataloging service builds its history of agent sessions purely from incoming notifications. After a crash kept the receiver offline for a while, the history has holes, and no error ever pointed to them.

Claude Managed Agents webhooks (beta on the Claude API and Claude Platform on AWS, header `managed-agents-2026-04-01`) aren't a durable log. For each endpoint and event, Anthropic makes up to three delivery attempts, with jittered exponential backoff between 5 and 120 seconds. A response that triggers auto-disable of the endpoint, such as a `3xx`, is never retried. Once the last attempt fails, the event is dropped: it isn't queued for later, and nothing signals the loss.

A service that needs to observe every transition has to reconcile by listing or fetching the resources through the API, for example with `client.beta.sessions.retrieve(...)` in Python.